**Q: I was browsing Anthropic's oncall-kit repo on GitHub and found `test-fixtures/corpus/threads/INC-2019.md`. It reads like an incident chat, but it's made up for testing, right?**

Yes, it is invented. The file's heading marks it "FICTIONAL — test fixture", meaning sample data rather than a record of a real outage. In the thread, an alerts bot reports that `mq-stall` is firing, and an on-call engineer picks it up. The engineer checks the `mq.depth` panel, searches the coordinator logs, looks for a deploy that touched the coordinator, names lock contention as the root cause, restarts the coordinator and resolves the incident once metrics return to baseline. The engineer's name, the dates and the incident details describe no real person or event.